`code_execution_20260521` is a version of the Claude API code execution tool that uses the same runtime as `code_execution_20260120`. The two differ in the tool description. The `code_execution_20260521` description informs Claude of the 90-second wall-clock limit on each Python cell in programmatic tool calling, the feature that lets sandbox code call the request's other tools. Knowing the limit allows Claude to budget long-running cells.